The `AsyncAnthropic` client of the Anthropic Python SDK takes async middleware and no other kind. Middleware is a function that runs around each request and forwards it through `call_next`. To convert a synchronous one, declare it with `async def`, put `await` in front of `call_next(request)`, and swap the types: `CallNext` becomes `AsyncCallNext`, and `APIResponse` becomes `AsyncAPIResponse`.

```python
async def logging_middleware(
    request: APIRequest, call_next: AsyncCallNext
) -> AsyncAPIResponse[Any]:
    print(f"-> {request.method} {request.url}")
    response = await call_next(request)
    print(f"<- {response.status_code}")
    return response
```